To submit several Claude API prompts for asynchronous processing from Python, put each prompt's `model`, `max_tokens` and `messages` in `MessageCreateParamsNonStreaming`, then wrap that in a `Request` labeled with a `custom_id`. The list goes to the Message Batches API through `client.messages.batches.create`, and the batch's `id` and `processing_status` can be read from what comes back.

```python
import anthropic
from anthropic.types.message_create_params import MessageCreateParamsNonStreaming
from anthropic.types.messages.batch_create_params import Request

client = anthropic.Anthropic()

item = Request(
    custom_id="request-1",
    params=MessageCreateParamsNonStreaming(
        model="claude-opus-5-6",
        max_tokens=16000,
        messages=[{"role": "user", "content": "Explain quantum computing basics"}]
    )
)
batch = client.messages.batches.create(requests=[item])
print(f"Batch ID: {batch.id}")
print(f"Status: {batch.processing_status}")
```